**Where sec-default reads its override option**

Claude Code's sec-default mod reads `allowModsToOverrideDenyRules`, the option that lets a person's plugins override deny rules, from the managed source only:

```js
$.settings.read({ source: "policy" })
```

The same key placed in a person's, a project's or a local settings file, or passed in `--settings`, is never consulted. A policy that cannot be read leaves all the rules holding.